`addUserMessageOfBetaContentBlockParams` is the wrong name to write on the beta `MessageCreateParams` builder of the Claude Java SDK. Both the beta and non-beta builders call this method `.addUserMessageOfContentBlockParams(...)`, and it adds a user message made of content blocks. Only the item type differs: `ContentBlockParam` on the non-beta builder and `BetaContentBlockParam` on the beta one.

```java
// beta builder; imageBlock comes from BetaImageBlockParam.builder()...build()
.addUserMessageOfContentBlockParams(List.of(
    BetaContentBlockParam.ofImage(imageBlock)))
```